**Q: I ran an intake last week in the same folder. Won't a new one overwrite those files?**

It shouldn't. The prospect-intake skill in Anthropic's Claude for Financial Advisors plugin tells Claude never to replace another prospect's or an earlier intake's files. If any of `prospect-summary.md`, `analyst-handoff.md` or `what-to-expect.md` already exists, Claude adds the first number free for all three before `.md`:

```
prospect-summary-2.md
analyst-handoff-2.md
what-to-expect-2.md
```

After `-2` comes `-3`. Claude uses the numbered names from then on, including in the files written by the /compliance review, such as `prospect-summary-2-compliance-redraft.md`.